Two less expensive settings held their own against a costlier one on 44 fully graded research tasks that Anthropic scored on November 3, 2026. Claude Opus 5.5 at `medium` effort came out 1.9 points ahead of a setting priced about 2.9 times higher, with the costlier model's difference spanning -3.6 to -0.2 at 95%. Claude Sonnet 5.5 at `high` sat 0.5 points behind it (interval -1.2 to 2.2, which includes zero), although that setting cost about 4.3 times Sonnet's price. The costlier setting was Claude Fable 5.2 at `high`, run before release on DeepResearch Bench II.